**What would I realistically use Wispr Flow with Claude for, and where do I begin if I've never used Wispr Flow?**

The Wispr Flow listing in the Claude marketplace offers three example situations: recapping a standup, prepping for a 1:1 (a one-on-one meeting), and chasing down a decision from three weeks ago. In each, the listing says, Wispr Flow supplies Claude with the context it needs to help. To get started with Wispr Flow itself, the listing sends people to wisprflow.ai. The integration is added from the marketplace page with its "Add to Claude" button.